A change that speeds up ordinary requests to the Claude API may leave the worst cases untouched, because the levers that help a normal task are not the same levers that help an unusually slow one. If a team says that most tasks finish acceptably while a few drag on, the cause behind those few has to be understood before anything is selected. That group of stragglers is called the slow tail, as distinct from the typical wait.